Usual model prices cover most line items when a refused Claude request is resent to a different model. The exception is the set of cached tokens that earn a credit, which are billed as cache reads on that model. For working out that credit, the cache is valued at the 5-minute write price. Both the narrow scope and the 5-minute valuation are terms of fallback credit, a feature that Claude Platform offers in beta.